Your main agent's model supports async tools, yet the Claude Managed Agents session create is still rejected with a 400. Look first at overrides, because the API evaluates the model that results from them. Then look at each predefined agent the main agent lists, since all of their models are tested whether or not the session starts them. The advisor's model can be ruled out, as it isn't examined. An unsupported model among those tested yields `async_tools_unsupported`.